**What happens when nobody has picked a publishing policy in Claude**

In a Claude Team organization where no one has made a choice, members publish plugins and skills without review, because the value in effect is **Open**. An Enterprise organization in the same position gets **Requires review**, which holds each request for a reviewer's approval, although some Enterprise organizations get **Open** instead. These are the plan defaults of the **Publishing** setting under **Policy** in **Organization settings**.